**Shaping the request body for several limits**

Lena maintains an internal admin tool. When a manager saves the usage form, the tool sends whatever changed, and sometimes nothing has changed at all. She needs to know what a valid request body looks like.

In the Claude API's beta organization API, Set Workspace Rate Limits (`POST /v1/organizations/workspaces/{workspace_id}/rate_limits/{rate_limit_id}`) expects a body with a `limits` array. Each item is a `BetaWorkspaceRateLimitUpdateValue` object with a `type`, naming the rate limiter, and a `value`:

```json
{
  "limits": [
    {"type": "input_tokens_per_minute_cache_aware", "value": 50000},
    {"type": "input_tokens_per_minute", "value": null}
  ]
}
```

The array must hold at least 1 item and at most 16. Lena's tool should skip the call when nothing changed, because an empty array is below the minimum, and it should keep each request to 16 entries or fewer.